**Posting, reading and deleting comments on a Zoom task**

For an integration that works with comments in Zoom Tasks, posting and deleting use a singular scope name and reading uses a plural one. The Zoom plugin in anthropics/knowledge-work-plugins, a Claude plugin for building Zoom integrations, sets out these OAuth scopes in `granular-scopes.md`:

```
Add     tasks:write:comment    tasks:write:comment:admin
Delete  tasks:delete:comment   tasks:delete:comment:admin
Get     tasks:read:comments    tasks:read:comments:admin
```